**Sizing a ticket: `code_execution_20260120` to `code_execution_20260521`**

*My team lead asked me to estimate this bump for our Claude API service. I budgeted two days to rework the response parser. Reasonable?*

That estimate is too high, because the parser doesn't need rework. The three current versions of the code execution tool (`code_execution_20250825`, `code_execution_20260120` and `code_execution_20260521`) all return the same documented response blocks. Switching among them means editing the `type` string in the tool definition:

```diff
- "type": "code_execution_20260120"
+ "type": "code_execution_20260521"
```

Parser review belongs to a different migration, the one from the legacy `code_execution_20250522`, where the block types do change. Check your model too: Claude Haiku 4.5 accepts the newer types but treats them like `code_execution_20250825`, without programmatic tool calling or REPL state persistence.